# Design Note: Caching by Default in a Shared Python Chat Function

**Context.** Several features in our application call Claude on Google Cloud's Vertex AI through one Python chat function. They share a tool list, and each feature supplies its own system prompt.

**Decision.** Prompt caching, which lets Claude reuse processed content across requests, is built into the function now rather than added later. This follows the Claude Academy course "Claude with Google Cloud's Vertex AI", which advises caching in chat functions by default and early in development. Most applications resend the same tool schemas and system prompts, and the savings in cost and time are significant across many similar requests.

**System prompt shape.** Callers pass the prompt as `system`. Caching it requires the request's `system` parameter to be a list with a text block that includes `cache_control`, so the function does the wrapping:

```python
if system:
    params["system"] = [
        {
            "type": "text",
            "text": system,
            "cache_control": {"type": "ephemeral"}
        }
    ]
```

The function separately marks the last tool in the tools list with the same `cache_control` value.

**Expected behavior when the prompt differs.** When a request keeps the shared tools but brings a system prompt that is not cached, Claude can do both operations at once: it reads the tool schemas from the cache and writes the new system prompt to it.

**Known limit.** That partial read occurs only if the tool schemas by themselves reach the minimum cacheable length. Below it, the tools breakpoint stores nothing, and a changed system prompt gets no read of the tools.